Task 5 of Anthropic's initiating-coverage skill (equity-research plugin, financial-services repository) pairs each reused piece of Task 1 company research with matching charts. The company description gets company overview charts, company history a timeline chart, and management bios an org chart if one is available. Products & services receive product portfolio charts, customers & GTM customer segmentation charts, the industry overview market size evolution charts, the competitive landscape competitive positioning charts, and the TAM analysis TAM sizing charts. The risk assessment is treated differently: it is formatted as the Investment Thesis & Risks section.